Reviewing a design doc for a pull-request review bot, a tech lead asks how far the team can trust its claims about handing a thread from one Claude model to another. She wants to know which models and settings those claims cover.

The claims concern preserved thinking, where `thinking` blocks holding earlier reasoning are replayed in later requests. The rules for mid-conversation model switches were observed on the Claude API with four models:

- `claude-opus-5`
- `claude-opus-5-5`
- `claude-fable-5`
- `claude-fable-5-1`

They were observed in both modes of `prefix_mismatch_behavior`, the setting for changed conversation histories: `"error"` and `"drop_block"`. As of 2026-09-03, a switch does not fail the request, and a block the current model cannot read is dropped. For the current rule, or for a pair outside these four models, the team should consult Anthropic's Preserved thinking page, which lists which models read which blocks.